The Zoom plugin's reference page "Multiple Meetings and Multiple Instances", part of the meeting-sdk skill in anthropics/knowledge-work-plugins, says what it usually takes to be in two Zoom meetings at once. Typically two separate instances of the Zoom Meeting SDK client are needed. Often the separation has to go further, to separate processes, separate browser contexts or separate devices.